**How does paging work for Managed Agents sessions on Amazon Bedrock? I expected `page=2` to give me the second page.**

The `page` query parameter takes a cursor, not a page number. Responses from the beta List Sessions endpoint (`GET /anthropic/v1/sessions`) can include two opaque cursor strings that start with `page_`. Copy one into the `page` parameter of your next request without trying to interpret it:

```
GET /anthropic/v1/sessions?page=page_N
```

Pass `next_page` to move forward. It is null or omitted when no more results remain, so your loop should stop in both cases. Pass `prev_page` to move backward; that cursor is null or omitted on the first page.